**Q: A colleague told me that Plugins API calls fail unless you send the `ce-plugins` beta header. Is that true for listing a plugin's versions?**

It isn't. On the List Plugin Versions endpoint of the Claude Plugins API, available to Claude Enterprise organizations, the `anthropic-beta: ce-plugins-2026-09-01` header is accepted but not required. What matters is the case where you omit it: a request without that beta header must send the `anthropic-version` header. This call leaves the beta header out and supplies the version header:

```bash
curl https://api.anthropic.com/v1/organizations/plugins/$PLUGIN_ID/versions \
    -H 'anthropic-version: 2026-10-21' \
    -H "Authorization: Bearer $ANTHROPIC_API_KEY"
```

Existing code that sends `anthropic-beta: ce-plugins-2026-09-01` can keep sending it.